**Recognising a tool call in an MCP sampling assistant message**

When a Model Context Protocol (MCP) server runs a tool loop over `sampling/createMessage`, it looks in assistant message content for blocks whose `type` is `"tool_use"`. Such a block gives the tool's `name`, a string `id` for the call, and the arguments as an object in `input`; none of these fields is optional. SEP-1577 (created 2025-09-30, Final status, a record of the accepted design that does not reflect later protocol changes) calls this type `ToolUseContent`.

```typescript
// a ToolUseContent block
{ type: "tool_use", name: "get_weather", id: "call_1", input: { location: "London" } }
```